An auction house's in-house programmer, Tunde, uploads one photo of each antique chair and wants Claude to comment on its style, its visible damage and the difficulty of restoring it. He assumed that one photo meant one request, so all three questions share a single prompt.

One input can go into several requests. In a parallelization workflow, where a task is split into sub-tasks that run simultaneously and are combined at the end, the same input, such as an image, is sent to Claude multiple times with different specialized prompts. Tunde sends the chair photo three times. One request looks only at style, another only at damage, and a third only at restoration difficulty. Each request stays focused on one aspect, and a final request to Claude brings the three analyses together.